Duplicate payments can happen when a charge that was already settled by card is handled like an open vendor bill. Card charges coming from Ramp or Expensify fall into this group: the money has gone out, so they need an account code and nothing more. Claude is told to code them without staging any payment, a rule found in the coding rules of the ap-processor skill in Anthropic's small-business plugin.